**Standalone and connected use of the HR Plugin**

Anthropic's HR Plugin works without any integrations: every command and skill can run from details the user provides, pasted handbook content or uploaded data such as a CSV. MCP connectors, which link Claude to outside tools, add more. An HRIS (human resources information system) and an ATS (applicant tracking system) auto-fill offers. An HRIS and a knowledge base supply onboarding templates. An HRIS also provides review history and live data for people reports. Policy lookup gains from a knowledge base, and comp analysis from a compensation data MCP.